A smart-building company's agent on the Claude API can control elevators, lighting, ventilation, parking gates and much more. Sending all those tool definitions up front fills the context, so the developer wrote a filter that guesses from keywords which definitions to include on each turn. The tool list now changes from turn to turn, and adding or removing tools mid-session invalidates the prompt cache.

Tool search replaces the filter. Claude searches the tool set itself and loads only the schemas relevant to the request, so a complaint about a stuffy meeting room brings in the ventilation tools without every other schema being in context from the start. The definitions that Claude loads are appended rather than swapped in. The existing prefix is preserved, and the cache stays valid.